**Falling back to ordinary requests when threading can't work (TypeScript)**

Two signals show that a Claude conversation won't work on a message thread, the beta feature that stores history server-side. The first is a `thread_unsupported_request` error. The second is `thread_not_found` on the continue request that directly follows a replay of the full conversation, showing that the API can't store it. The SDK thread helper (`@anthropic-ai/sdk` 1.2.0 and newer) can react to either by dropping `thread` from that turn onward. The setting is `continue_unthreaded`:

```typescript
const thread = client.beta.messages.thread({
  model: "claude-opus-5-6",
  max_tokens: 16000,
  unsupportedRequestBehavior: "continue_unthreaded",
});
```